**Q: I heard that over 30% of the pull requests Cursor merges internally come from its cloud agents. Is that figure right?**

Yes, that matches the claim in the description of Alexi Robbins's Code with Claude session, "Giving coding agents their own computers: how Cursor built cloud agents." At the time it was written, the description put the cloud agents behind "30%+ of Cursor's internal merged PRs," where PRs are pull requests. The number refers to pull requests merged internally at Cursor. The agents in question are the ones that each run in their own isolated virtual machine, where they write code, spin up browsers and test their changes. Robbins is Head of Engineering for Cursor's async agents.